**Cheaper settings on the cache pre-warm: harmless saving or not?**

*A pre-warm never answers anything, so I planned to lower effort and skip thinking on it. Only the system prompt has to match, correct?*

The system prompt is only part of what has to match. On the Claude API, the thinking and effort settings are both rendered into the prompt, and prompt caching is a prefix match on that rendered prompt. A pre-warm (a `max_tokens: 0` request sent ahead of traffic to write the cache) that uses different settings can create an entry your real requests never hit. You would pay the normal cache-write charge without speeding up the first real request.

Send the values production sends. A `max_tokens: 0` call bills zero output tokens anyway. One setting can't be copied: `max_tokens: 0` rejects extended thinking, `thinking.type: "enabled"`.